`roles/claude.user` (Claude User) carries everything that a self-hosted sandbox worker needs on Claude Models on Google Cloud (Anthropic managed), and so does `roles/claude.admin` (Claude Admin). That set is wider than `environments.processWork`, the IAM permission for polling and handling work items, which cannot run a session without others. Examples of the additional permissions are `sessions.get` for reading the session and its events, `sessions.update` for sending tool results, and `skills.get` for downloading the agent's skills.